# Troubleshooting: List Slack Workspaces fails with an error

**Applies to:** `GET /v1/organizations/claude_tag/slack_workspaces`, the beta Claude API method that lists the set-up Claude Tag Slack workspaces an organization owns.

**Symptom:** The call returns HTTP 403, and the status line alone does not say which error occurred.

**Where to look:** Open the response body and read `error.details.error_code`. List Slack Workspaces puts its own error codes in that field. The status cannot separate them, because all four use the same one:

| `error.details.error_code` | HTTP status |
|---|---|
| `api_key_scope_missing` | 403 |
| `claude_tag_writes_not_enabled` | 403 |
| `compliance_configuration_restricted` | 403 |
| `organization_level_scoped_api_key_required` | 403 |

A log that records only "403" has thrown away the detail that distinguishes these cases. Record the code as well.

**Symptom:** The failure matches none of the four codes.

The table covers only the codes specific to this method. Like every method of the Claude API, List Slack Workspaces can also answer with the general HTTP errors, so an unlisted failure is not unexpected. Two other statuses have a known cause on this endpoint. A workspace of a Slack Enterprise Grid that the organization has connected returns 404 until it is set up. A request with `include_inherited=true` fails with 503 rather than resolve against a settings level that could not be read.

**Not an error:** Looking up one workspace with `slack_workspace_id` gives an empty `data` array when that workspace is not set up. That parameter takes Slack's identifier, such as `T0123ABCD`, and not the `slws_` value in the workspace's `id`.